# Comparison: assigning and unassigning in Zoom Phone

Zoom Phone has several endpoints that attach something to a container or detach it. The Zoom plugin (`partner-built/zoom-plugin` in anthropics/knowledge-work-plugins) maps them to granular OAuth scopes in `skills/oauth/references/granular-scopes.md`. For the SMS Campaign and Shared Line Group endpoints, as for SMS Consent, Setting Templates, Settings and Shared Line Appearance, scopes read `phone:<action>:<resource>:<level>`, with read, write, update or delete as the action and both `:admin` and `:master` offered as the level.

| What is attached | Attach scope | Detach scope |
|---|---|---|
| Phone number on an SMS campaign | `phone:write:sms_campaign_number` | `phone:delete:sms_campaign_number` |
| Phone numbers on a shared line group | `phone:write:shared_line_group_number` | `phone:delete:shared_line_group_number` |
| Members of a shared line group | `phone:write:shared_line_member` | `phone:delete:shared_line_member` |

Each entry is completed with `:admin` or `:master`. In all three rows, attaching is a write and detaching is a delete.

The rows differ in how many detach endpoints sit behind the scope. SMS campaigns have one, "Unassign a phone number". Shared line group numbers have two, "Unassign a phone number" and "Unassign all phone numbers", and both use `phone:delete:shared_line_group_number`. Members also have two, one for a single member and one for several members, and both use `phone:delete:shared_line_member`.

The endpoint title "Unassign a phone number" appears under both SMS Campaign and Shared Line Group with different scopes, so the group heading decides which resource name applies. The member resource is also named without the word "group".